**Q: I figured that using a helper script means our Claude Platform on AWS key never leaves the laptop, even for Code sessions over SSH. Is that correct?**

No. Unless a launcher supplies the credential, Claude Desktop passes the key to the SSH host, whether it's an API key from the configuration or the key that your helper script prints. On that host, the same user account can get the key, and so can a root user.

Two precautions follow for administrators of Claude Desktop on 3P. Prefer a helper script that prints a short-term key. Also limit `sshHostAllowlist` to hosts that you trust, because a host that runs one of these sessions without a launcher receives the key.